Only one API is listed as supporting unbuffered delivery of tool input on Claude Platform. A developer who wants a long parameter, such as a block of code, to start arriving sooner through fine-grained tool streaming builds the request against that API and can use any model, since the status is Available for all of them. The API in question is the Messages API.